`user.message` and `user.define_outcome` divide automation work in Claude Managed Agents (beta) by what the session or scheduled run does. `user.message` kicks off work that changes records in outside systems, such as filing, escalating or closing tickets. `user.define_outcome`, which sets a rubric-graded goal called an outcome, fits work that produces an artifact such as a report, dataset or PR, even if the agent then emails or posts it. When a run does both, the artifact decides and the outcome is used.